# The life cycle of a Claude Code cloud session's VM

A Claude Code cloud session runs its shell commands and file edits, by default, in an isolated virtual machine that Anthropic manages. That VM is temporary. In an Anthropic-hosted environment it ends in one of two ways.

The first is inactivity. After a period without activity the VM pauses, and a paused VM can later be reclaimed. Waiting on a person counts as inactivity: a session that needs you to approve an MCP connector tool call, or to sign in to an MCP server, is inactive for as long as it waits, and it can expire before you respond.

The second is age. A session that stays active still loses its VM, at most 30 days after the VM was created.

Reclamation does not end the conversation. Reopening the session from claude.ai/code provisions a fresh VM. Two things come back: the conversation history, and the tracking of MCP tasks that are still running on a connector. Any other background work that was running or pending is gone, as are files that existed only on the old VM.

Recovery differs by the kind of work that was lost. For shell commands, Claude Code tells Claude which ones stopped, and you ask Claude to rerun those you still need. For subagents, Claude Code reports which stopped and which of them can be resumed instead of started over, and you ask Claude to continue their work. Session-scoped scheduled tasks must be set up again, either by asking Claude to schedule them or by rerunning your earlier `/loop` command.